**Which headers must reach the upstream, by gateway setup**

What an LLM gateway in front of Claude Code relays depends partly on where it sends traffic and how it authenticates. A gateway forwarding to the Amazon Bedrock Invoke API keeps the `X-Amzn-Bedrock-*` headers, Guardrail headers among them. One fronting the Claude Platform on AWS keeps `anthropic-workspace-id`. If the gateway reaches Anthropic using the developer's claude.ai login rather than its own key, `Authorization` has to go through intact. Alongside these conditional cases, the gateway leaves `anthropic-beta` and `anthropic-version` unchanged on their way upstream.